**Quick way to see which Claude Code plugins I have installed, and which ones are off?**

Use the `/plugin list` command, which arrived in Claude Code 2.1.163 on June 4, 2026. It lists your installed plugins and accepts two filters, `--enabled` and `--disabled`.

```
/plugin list
/plugin list --enabled
/plugin list --disabled
```

The first line shows the installed plugins, the second narrows the output to the enabled ones, and the third shows the disabled ones, which answers your question about what is turned off. If the command isn't available, run `claude --version` to check whether your build predates 2.1.163.